**Q: I'm on Outlook for Mac and tried following the Windows steps (Add apps, Manage your apps) to get rid of Claude. Is it different on a Mac?**

Yes, the removal route for Claude for Outlook depends on your client, and on Mac it goes through a browser. Open the Add-Ins for Outlook dialog at https://aka.ms/olksideload in your browser, find Claude there, and remove it. The Add apps and Manage your apps path belongs to Outlook on the web and Outlook on Windows. Should the dialog give you no way to remove Claude, the add-in is under your administrator's control, and you need to ask them to take it off.